**Plugins as packages for skills and connectors**

A plugin packages custom skills and connectors for Claude so that they install together. Build one when you have several skills that belong together, or when a skill depends on a connector, the MCP link that reaches another service, and both should arrive at once. A plugin can be submitted to the directory, where Anthropic checks it before listing it.